No security patches, no bug fixes and no further updates will arrive, and anyone who files an issue or opens a pull request will not have it reviewed. Those are the terms attached to the Long-Horizon Coding Agent Demo (anthropics/riv2025-long-horizon-coding-agent-demo), an agent system made for the demo at AWS re:Invent 2025. The project has since been archived, and its code remains available only as reference material in its existing state.